Resumable Messages is a beta feature of the Claude Messages API under which one turn can span several requests. Enabling it on a request changes how five `stop_reason` values are handled: `max_tokens`, `tool_use`, `pause_turn`, `refusal`, and `model_context_window_exceeded`. For those values, the application follows the handling defined for Resumable Messages rather than the standard steps and samples.